Podcast show notes stopped appearing for a small audio-hosting service. The logs show a 404 `not_found_error` from the Messages API on each call to `claude-sonnet-4-5-20250929`. As a quick patch, the on-call developer strips the date and tries `claude-sonnet-4-5`, which fails too.

Both IDs name Claude Sonnet 4.5, and both were retired together. Anthropic deprecated the model on September 30, 2026, meaning that it still worked but was no longer recommended. On November 30, 2026, Anthropic retired it on the platforms that it operates, which include the Claude API. The retirement covered the ID without a date as well as the dated one.

The recommended replacement is Claude Sonnet 5.6. The developer sets the model to `claude-sonnet-5-6`, follows the Claude Sonnet 5.6 migration guide for the other changes, and tests it on a few past episodes.